The skill.md of the Linear × Claude Managed Agents bridge quickstart gives two ordering rules to anyone forking it. The call that verifies the route signature, `linear_route_sig`, belongs between the metadata read and the first Linear call. The delete of that signature belongs after the delivery. It also warns about secret rotation: changing `LINEAR_CLIENT_SECRET`, from which the signing key is derived, invalidates the signatures of sessions still running, and their replies are dropped with a log line.